**The three outcomes of a custom search tool call**

In tool-based search on the Claude Messages API, Claude calls a tool that you define, and your application answers with a `tool_result` block in the next user message. Filling that result with `search_result` blocks, each carrying a `source`, a `title` and text, lets Claude cite what the tool found. The approach fits real-time lookups and dynamic retrieval-augmented generation (RAG), where the query isn't known until the conversation is under way. It is available on every model.

The first outcome is a plain success. The tool returns its matches as `search_result` blocks and keeps only the most relevant ones, because returning too many risks overflowing the context.

The second outcome is a success with a remark attached, such as a note that an article covers an older product version. The remark can't be its own `text` block in the tool result. Once a `tool_result` content array contains one `search_result`, every block in it has to be a `search_result`, and anything else produces a validation error. The remark goes inside one result's `content` array, where it can also be cited:

```json
{
  "type": "search_result",
  "source": "https://docs.company.com/setup",
  "title": "Setup Guide",
  "content": [
    { "type": "text", "text": "Install the agent on each host." },
    { "type": "text", "text": "Note: this guide covers the previous release." }
  ],
  "citations": { "enabled": true }
}
```

The third outcome is a failed or empty search. Here the tool shouldn't raise an error. It returns an ordinary text block that describes what happened, for example `{"type": "text", "text": "No results found."}`. That array contains no search result, so the all-one-type rule isn't triggered. A model such as `claude-opus-5-6` then explains the empty result to the user, and the conversation goes on.